**The component that connects to api.pagespool.com**

A connection to `api.pagespool.com` is listed for a component called Pagespool for LaTeX. That component is one half of a pair, and its companion is named `latex-to-pdf`. Together they are the two included parts of LaTeX to PDF, the Claude marketplace plugin with which Claude compiles LaTeX and returns a PDF of a resume, CV, cover letter, paper or set of slides.